A library catalog system in Java asks Claude to write book descriptions, and its traffic crosses a campus proxy that reads `X-Api-Key`. Following an SDK upgrade the proxy reports a missing key, although the code still calls `apiKey` on the client builder.

In the Anthropic Java SDK for Claude API version `2026-10-21`, `apiKey` on the `AnthropicOkHttpClient` builder sends the key as `Authorization: Bearer <key>`. One solution is to change the proxy to read `Authorization`. When that isn't possible, set the old header directly with `putHeader`:

```java
AnthropicClient client = AnthropicOkHttpClient.builder()
    .putHeader("X-Api-Key", apiKey)
    .build();
```

The `putHeader` call replaces the call to `apiKey`, so the developer removes that call from the builder chain. The proxy then finds the header it expects, and the Claude API accepts a key in either `X-Api-Key` or `Authorization`.